**Q: I look away while Claude Code works and miss the moment it needs my input. Can it make a sound? I'm not running screen reader mode.**

Yes. Give the `preferredNotifChannel` setting the value `"terminal_bell"`:

```json
{
  "preferredNotifChannel": "terminal_bell"
}
```

Claude Code then rings a terminal bell when Claude is waiting on you. This option provides the bell outside screen reader mode, the opt-in plain text interface for tools such as VoiceOver and NVDA, so it fits your setup. It is a setting, not a flag or an environment variable, so it goes in a Claude Code settings file.